**Removing `/etc/claude-desktop-ssh.old` when it is a link**

`/etc/claude-desktop-ssh.old` is what remains after the settings folder on a Claude Desktop SSH host has been swapped for a new one. Before removing it, look at what it is:

```bash
ls -ld /etc/claude-desktop-ssh.old
```

If the output shows a link, delete it as root with the command below, writing no slash at the end of the path. The remaining cleanup steps for an old folder are then skipped.

```bash
rm /etc/claude-desktop-ssh.old
```